# Code review: a Claude Code policy file for a Claude Enterprise organization

An administrator submitted this draft and proposed committing it to a repository as `.claude/settings.json`. The stated goals were to run only approved hooks, keep local session data for a week, and show everyone a message.

```json
{
  "allowManagedHooksOnly": true,
  "cleanupPeriodDays": 30,
  "companyAnnouncements": "Run /status to confirm your Enterprise organization."
}
```

**Location.** `.claude/settings.json` is the shared project file, ranked fourth of five in Claude Code's settings hierarchy. An organization-wide policy belongs in managed settings, the highest tier, which user and project settings cannot override. Deliver it from the admin console (server-managed) or as a `managed-settings.json` file deployed by IT (endpoint-managed).

**Hooks.** The value is correct. As a managed setting, `allowManagedHooksOnly` at `true` limits Claude Code to running managed and admin-approved hooks.

**Retention.** `cleanupPeriodDays` controls how long local session data, meaning transcripts and other application files, is retained. Thirty days is already the default, so the draft changes nothing here. One week calls for `7`.

**Announcement.** `companyAnnouncements` displays messages to all Claude Code users, and its value is an array of strings. The draft supplies a bare string, so wrap it in brackets even though there is only one message.

Approved version, for managed settings:

```json
{
  "allowManagedHooksOnly": true,
  "cleanupPeriodDays": 7,
  "companyAnnouncements": ["Run /status to confirm your Enterprise organization."]
}
```

Both delivery channels use the same JSON format, but they don't merge. If server-managed settings deliver any keys, an endpoint-managed file is ignored entirely, so place all three keys in the channel that is active.